The policy-starter skill in the ai-governance-legal plugin of Anthropic's claude-for-legal repository keeps a table of model AI policy sources by jurisdiction. Its US row names ABA Formal Opinion 512, state bar guidance, the ILTA model policy, CLOC templates and AI policies published by peer firms; the skill says the CA, FL, NY and TX bars all have published AI guidance. Its UK row names the Solicitors Regulation Authority risk outlook, Law Society AI principles, ICO AI guidance and Bar Council guidance.